**Computer use and files outside connected folders**

Computer use, in beta on Claude Team and Enterprise plans, lets Claude work in the apps that a member has approved. Through those approved apps, Claude can open, change, or delete files that lie outside the member's connected folders. Anthropic states that folder limits don't apply to this access, and that the Read only setting doesn't apply either.